**Q: When an agent passes my MCP tool a basket ID that timed out, I return "invalid argument". The agent just retries and then gives up. What should I send?**

Send an error that names the real cause, such as "basket `bsk_a1b2c3` has expired". SEP-2567 (created 2026-03-11) recommends that a Model Context Protocol tool receiving a state handle for expired or destroyed state say exactly that. A state handle is the ID returned by a creation tool such as `create_basket`. A clear expiry message lets the model recover by calling the `create_*` tool again for fresh state. An opaque message like "invalid argument" typically leads to the retries or failure you are seeing. The SEP offers this as non-normative advice, so the exact wording is yours.